Lesson sequence is the sixth section of a science plan written with Anthropic's `k12-lesson-plan-creation` skill, and it lays out the phases for the lesson's grade band. Every investigation phase in it carries 3 or more look-fors. Each look-for names the specific student behavior, why it matters for the three-dimensional standard (practice, core idea and crosscutting concept) and what the teacher should do. Every discussion phase includes specific science-based prompts, not generic ones.